**Q: Can I just sum up `cost_usd` from our Cowork telemetry and call that our bill?**

No. The cost values in Cowork's OpenTelemetry events are approximations, and the official billing data is in your billing dashboard. Use the dashboard whenever you need the real figure.

The `cost_usd` attribute is still useful for understanding usage trends across users and teams. It appears on API request events (event name `api_request`), which Cowork logs for each API request to Claude, and it holds the estimated cost in USD. Group those events by `user.account_uuid` or `organization.id` to get per-user or per-team breakdowns. OpenTelemetry monitoring for Cowork is available on Team and Enterprise plans.